# Code review: a token-count helper with an overly broad docstring

**Pull request:** add a pre-send size check for Claude prompts (Python SDK)

```python
import anthropic

client = anthropic.Anthropic()

def count(messages):
    """Works unchanged on every platform, including bedrock-runtime."""
    response = client.messages.count_tokens(
        model="claude-opus-5-6",
        messages=messages,
    )
    return response.json()
```

**Comment 1, on the call: approved.** `client.messages.count_tokens` is the Python SDK method for token counting, the feature that reports how many input tokens a message contains before you send it to Claude. The endpoint behind it is `/v1/messages/count_tokens`, and the response carries an `input_tokens` value. Please add a code comment saying that the number is an estimate, since the count at message creation can differ by a small amount.

**Comment 2, on the model: approved for the Claude API.** Every model supports token counting for the Messages API on the Claude API, so `claude-opus-5-6` is fine here. Consider making `model` an argument, because the endpoint counts under the tokenizer of whichever model you pass.

**Comment 3, on the docstring: change requested.** The claim about Amazon Bedrock (bedrock-runtime) is wrong for two reasons:

1. The route is different. On bedrock-runtime, tokens are counted through Amazon Bedrock's `CountTokens` API, so that deployment needs its own code path.
2. The model list is shorter. Only four models can be counted there: Claude Opus 4.6, Claude Opus 4.5, Claude Sonnet 4.6 and Claude Haiku 4.5. The hard-coded `claude-opus-5-6` is not among them.

Suggested replacement:

```python
"""Counts input tokens on the Claude API before a Messages API request."""
```

**Status:** merge once the docstring is narrowed. Track bedrock-runtime support as a separate change that calls `CountTokens` and accepts only the four models named above.